Before Claude can analyze how marketing campaigns performed, the data has to be in the chat. A marketer holding an XLSX file of campaign results has two ways to add it. The file can be dragged and dropped into the chat box area, or it can be found by browsing after a click on the (+) button in the chat bar.